**Q: I'm sketching a service that schedules Zoom meetings on request. What components does the Zoom plugin's reference architecture put between the caller and the response?**

The REST + webhooks chaining guide in the partner-built Zoom plugin, part of Anthropic's knowledge-work-plugins repository, draws the synchronous path around an Orchestrator API. A client or API caller sends its request to the Orchestrator API, which relies on three parts. An OAuth token manager handles tokens. A REST API worker creates and updates meetings. Persistence holds the meeting state and the idempotency keys. The caller then receives an immediate REST result. Events coming from Zoom follow a separate, asynchronous route in the same architecture, called the Zoom Event Pipeline.